**The virtual pet beside the Claude Code message box**

For a time, Claude Code could hatch a virtual pet that sat next to the message box. That feature lasted through January 3, 2027 UTC. The command that hatched the pet was `/buddy`, and it has since been removed from Claude Code. Someone who remembers the pet and asks how to get one is asking about a command that has been taken out.